The broker flow (`inferenceFoundryAuthFlow` set to `broker`) in Claude Desktop on 3P with Microsoft Foundry has the operating system's native Microsoft identity broker issue the token. For that reason, the sign-in satisfies Conditional Access policies that require a compliant or managed device or token protection. The device-code and browser flows cannot satisfy those policies on their own. Devices using the broker flow must meet the OS identity broker's platform requirements.